A developer who wants to run core Zoom diagnostics without first obtaining Zoom Marketplace credentials can do so with Zoom's Probe SDK. No `.env` key is mandatory for the SDK itself either. Both points appear in `partner-built/zoom-plugin/skills/probe-sdk/references/environment-variables.md`, the Probe SDK environment-variables reference of the partner-built Zoom plugin in anthropics/knowledge-work-plugins on GitHub. The claim about credentials is worded to cover core diagnostics.